A background agent, an agent `Stop` hook and the "ralph-wiggum" plugin are the three recommended approaches for very long-running Claude Code tasks. With the first, you prompt Claude to verify with a background agent when it is done. The `Stop` hook, which is logic run deterministically at a lifecycle event, performs deterministic checks and is preferred for auditable workflows. Ralph-wiggum is a community plugin. Community plugins are not reviewed or sanctioned by Anthropic, so check with your administrator before installing one in a managed environment.